**Q: I signed up for Claude Pro on my iPhone. I want to swap my card and grab a receipt. Do I do that in Claude's Settings > Billing?**

No. When you subscribe to Claude Pro, Max, or Ultra through Claude for iOS or Claude for Android, the app store handles the payment: the Apple App Store or Google Play. Your payment method and your receipts are managed through your app store account, so for a subscription bought in Claude for iOS, go to your Apple App Store account for both tasks. The billing steps in Claude's Settings > Billing, such as viewing invoices or updating a card, apply to subscriptions purchased on the web.